Respond to Review Case, a beta endpoint of the Claude API, can be called from curl with a one-field JSON body. The request below closes the compliance review case `$CASE_ID`, a record of messages that Anthropic flagged, with a finding of no violation. An Admin API key with the `write:compliance_review_cases` scope can make the call. The `anthropic-version` and `anthropic-beta` headers are optional here.

```bash
curl https://api.anthropic.com/v1/compliance/review/cases/$CASE_ID/respond \
    -H 'Content-Type: application/json' \
    -H 'anthropic-version: 2026-10-21' \
    -H "Authorization: Bearer $ANTHROPIC_API_KEY" \
    -d '{
          "determination": "no_violation"
        }'
```